**Once an MCP server fails mid-session, is the session stuck without it? Do I need to start over?**

You don't need a new session just to get another attempt. Claude Managed Agents (beta) retries the connection to the Model Context Protocol (MCP) server the next time the session moves from `session.status_idle` to `session.status_running`.

What happens in the meantime is your decision. After the `session.error` event reports a connection or authentication failure, your application can:

- Block further interaction with the session.
- Kick off a rotation of the credential.
- Allow the session to carry on without the tools of the affected server.

For example, you might halt interaction when the task depends on that server, and continue when its tools are optional.